**`server-side-fallback` beta: required for the rest of the conversation**

The `server-side-fallback` beta (for example `server-side-fallback-2026-07-01`) lets the Claude API retry a refused request on another model, and it's also what lets a request carry a `fallback` content block in its message history. After such a block enters the history, each later request of that conversation needs the beta. Without it, the API returns a 400 `invalid_request_error`:

```text
messages.{i}.content.{j}: Input tag 'fallback' found using 'type' does not match any of the expected tags: {tags}
```